Grace runs IT for a manufacturer on an Enterprise plan. The finance team has asked to delegate tasks to Claude, and leadership wants to start with that team alone before widening the rollout. The only switch Grace has found seems to cover the whole company.

She is right about the switch. The **Enable for your organization** toggle for Claude Cowork, found under **Cowork** in Organization settings > Cowork, is an organization-wide setting, so it can't single out a department. Enterprise plans have another route: groups and custom roles can be used to enable Cowork for specific teams. Grace can use a group and a custom role to give Cowork to finance instead of to everyone. This team-by-team option belongs to Enterprise plans, while the organization-wide toggle exists on both Team and Enterprise plans.